**Managed Agents list over raw HTTP: when do I stop looping?**

Stop when `next_page` comes back as `null`. On the Claude Managed Agents (beta) list endpoints that use the `page`/`next_page` scheme, which is most of them, the response field `next_page` holds the cursor for the following page. A cursor is an opaque marker that you send back in the `page` query parameter. While `next_page` contains a value, request another page with it. Once it is `null`, there are no more results. For example, when listing sessions with `GET /v1/sessions`, the loop is: send the request, process the items, read `next_page`, and exit if it is `null`.